Charging Acme, a linked customer, for a Claude API call takes three pieces on the request from the developer's operator service account, the non-human account that the back end sends as. Acme must be identified by its user profile, Acme must be marked as the payer, and the beta must be enabled, since Linked billing is in beta:

```text
anthropic-user-profile-id: <ID of Acme's user profile>
```

```json
"billing_policy": { "bill_to": "user_profile" }
```

Only requests that send `billing_policy` need that third piece, the beta header `user-profiles-billing-2026-10-01`.